**Q: Trying to override the token limit through `extraBodyParams` in PHP. Which spelling does the key need, and does my value merge with the normal argument?**

Write `max_tokens`. Keys in the Anthropic PHP SDK's extra request options follow the Claude API's spelling, whereas `maxTokens` is the SDK's named parameter.

```php
use Anthropic\RequestOptions;

$message = $client->messages->create(
    maxTokens: 1024,
    messages: [['role' => 'user', 'content' => 'Hello, Claude']],
    model: 'claude-opus-5-6',
    requestOptions: RequestOptions::with(extraBodyParams: ['max_tokens' => 2048]),
);
```

No merge takes place. An `extraBodyParams` key that matches a documented parameter replaces the whole parameter, so 2048 is the value sent here. The rule matters most for parameters with nested values: those are replaced along with everything else, so the extra value has to be complete.